**Drug-discovery servers in the Bio-Research plugin**

Anthropic's Bio-Research plugin includes three MCP servers, its term for connected data sources and tools, that serve drug discovery work. Each carries a category placeholder. Under `~~chemical database`, deepsense.ai provides a database of bioactive drug-like compounds. Under `~~drug targets`, OpenTargets supports drug target discovery and prioritization. Under `~~clinical trials`, deepsense.ai provides the NIH/NLM clinical trial registry.